Headless deployment of an agent from Claude for Financial Services (anthropics/financial-services) relies on three pieces kept in `managed-agent-cookbooks/<slug>/`: `agent.yaml`, depth-1 subagents and steering examples. Together they form a managed-agent wrapper. When a person wants to start an action deliberately inside a session, they type something like `/ic-memo`, `/earnings` or `/comps`. Those explicitly triggered slash actions, filed under `plugins/vertical-plugins/<vertical>/commands/`, are what the repository calls commands.